**Anything in our Claude Enterprise plugin inventory that isn't in my deploy config is an orphan, so my script can delete it, right?**

That rule would destroy other people's work. The Plugins API inventory also includes plugins that members and administrators add in claude.ai, and a delete removes them for those people permanently. Not having been created by your pipeline is no reason to delete a plugin.

Have the script prove ownership instead. A plugin counts as the pipeline's own only when its `created_by` is an `api_actor` whose `api_key_id` belongs to one of the pipeline's keys:

```json
"created_by": { "type": "api_actor", "api_key_id": "apikey_01Nq9vN6rT2zH7uW4bX5mR8s" }
```

Any other value, including `null`, is not proof that your pipeline made it. Run the same check on each of the plugin's versions before deleting.